**Change ticket: exclude a sandbox workspace from telemetry export**

*Platform:* Claude Platform on AWS. *Goal:* stop a telemetry destination from exporting a noisy sandbox workspace. The destination's **Workspaces** option uses an **All except** list.

*First attempt.* The assignee planned to use `RemoveTelemetryDestinationWorkspace`. That action and `AddTelemetryDestinationWorkspace` work only on destinations set to **Selected**, so neither applies here. An **All except** list is changed with `UpdateAccountTelemetryDestination`, which authorizes `POST /v1/organizations/telemetry_destinations/{id}`.

*Approver's condition.* The update action is not handed out for one small edit. One destination can export telemetry from all workspaces in all regions, so the update action and `CreateAccountTelemetryDestination` (`POST /v1/organizations/telemetry_destinations`) go only to principals trusted with the organization's entire telemetry. The platform administrator makes the edit and tests it with `POST /v1/organizations/telemetry_destinations/{id}/test`, authorized by `TestAccountTelemetryDestination`.

*Assignee's access.* The assignee keeps `ListAccountTelemetryDestinations` for `GET /v1/organizations/telemetry_destinations` and `GetAccountTelemetryDestination` for `GET` on `/{id}`. `DELETE` on `/{id}` would need `DeleteAccountTelemetryDestination`. This statement blocks it along with every other write route:

```json
{
  "Effect": "Deny",
  "Action": [
    "aws-external-anthropic:CreateAccountTelemetryDestination",
    "aws-external-anthropic:UpdateAccountTelemetryDestination",
    "aws-external-anthropic:DeleteAccountTelemetryDestination",
    "aws-external-anthropic:TestAccountTelemetryDestination",
    "aws-external-anthropic:AddTelemetryDestinationWorkspace",
    "aws-external-anthropic:RemoveTelemetryDestinationWorkspace"
  ],
  "Resource": "*"
}
```

All six names are spelled out because a deny on `aws-external-anthropic:Create*`, `Update*`, or `Delete*` would leave adding and removing workspaces allowed.